Eight questions and a listed time of 6 minutes describe the quiz that ends the Claude Academy course AI Fluency for Builders. A learner planning when to finish the course can use that 6-minute figure as a guide for the last step. The count of 8 covers the whole final quiz, on which the passing mark is 80%.